Writers at an animation studio brainstorm with Claude and often delete chats once an episode ships. The story department wants to keep those drafts for future seasons, so a developer wrote a job that notices a deletion and then tries to download the chat.

The job runs too late. The Compliance API cannot return content that has already been deleted, so reacting to a deletion leaves nothing to fetch.

When chat content or remote session transcripts (from sessions in the cloud) have to survive deletion, the copy must be made at ingestion. As the pipeline reads chat, file, artifact and remote session content from the Compliance API, it writes each item to the studio's own archive. The same design serves a legal hold, which also requires content to outlive deletion. These content endpoints serve Claude Enterprise data only.